**Q: I'm new to Anthropic's learning material and someone on my team mentioned "AI Fluency for Builders." Is that a product or a class? And is there some kind of test at the end?**

It's a course, not a product. AI Fluency for Builders is offered on Claude Academy (academy.claude.com), and it ends with a final course quiz. That quiz is the last step of the course and looks back over what the course covered, including writing product requirements and acceptance tests with AI and evaluating what AI produces. A learner who passes the quiz gets a completion badge added to their account.